To keep their customizations after leaving Claude Enterprise, users should plan some manual copying. Skills they built can be downloaded from Customize > Skills, and an admin can distribute skills to everyone with a plugin marketplace. Their personal instructions are in claude.ai settings under Instructions for Claude, or simply Instructions in the newer Settings layout, and that text gets copied over. Memory also needs copying, since it is present in an export but isn't imported. All three are hand-moved items in a migration to Claude Desktop on a third-party provider, called Claude Desktop on 3P.